Passing `--reuse-values` during a Kubernetes upgrade of self-hosted Claude Managed Agents from 0.17.0 or earlier calls for an extra setting if you run the egress gateway. So does a sandbox values file that caps the gateway's memory below `1Gi`. With less than that amount, the gateway can exhaust its memory and your sandboxes get cut off. In both cases, set `egress.gateway.resources.limits.memory` to `1Gi`.